**Q: We keep a lot of solution articles in Freshservice. Am I right that the Claude plugin can search them and write new ones too?**

You are. The Freshservice plugin for Claude lists six tools for solution articles and their categories. The four article tools are `fetchSolutionArticles`, `fetchSolutionArticleSearch`, `createSolutionArticle` and `updateSolutionArticle`, whose names cover fetching, searching, creating and updating. The two category tools are `fetchSolutionCategories` and `fetchSolutionCategory`. Both category tools are fetch tools, so within this group the create and update names on the plugin's Claude marketplace listing apply to articles and not to categories.